Is version four of a dog-training advice bot, built on Claude, really better than the original? The uncertainty range on its score is wide, and the developer is about to copy everything into a `v5` folder and rerun it unchanged to collect more data.

The copy is unnecessary. In eval hill-climbing, where a Claude app is improved in rounds against a fixed eval, a variant's interval is tightened without a new round directory. She runs more reps, meaning repeated runs of the eval cases, and appends them to version four's existing `results.jsonl`. She does the same for the baseline so the comparison stays fair.

Then she rebuilds the report, which recomputes from whatever rows are there. The rebuild should happen after the runner has exited, because a build during appending shows scores from only the cases that have landed so far.